Teams on Claude Models on Google Cloud (Anthropic managed) can have the API retry a refusal on a second model, just as teams on the Claude API can. On both platforms the capability has beta status, covers select models only, and is reached through the Messages API. It isn't available with Managed Agents, where the refused turn is handled as the "Refusals and fallback" documentation describes. The capability is named server-side fallback.